**What's the difference between a measuring budget and a cost limit when tuning Claude API latency? They sound like the same thing to me.**

They are separate numbers. A measuring budget pays for the billed runs that time candidate changes, and it covers every run inside it and nothing beyond. A cost limit per task says how much more each completed task may cost after a change is adopted.

Naming the first doesn't set the second. Unless you have named a per-task limit or said you want speed at any price, `/claude-api latency-optimize` takes the limit to be no extra cost. A change that costs money, fast mode for example, is then proposed with its price and isn't written into your code until you choose a limit that covers it.